**Q: I'd like Claude to be able to ping my phone with a push notification, ideally with a sound I pick. Is there anything in the Claude marketplace for that?**

Look at Vybit Notifications, which is listed among the plugins in the Claude marketplace. It integrates Claude with the Vybit notification platform, and its listing sums up the purpose in one line: "Send push notifications with personalized sounds via the Vybit platform". The notifications go out through Vybit, and the plugin gives Claude a set of tools for working with that platform, including triggering push notifications with custom sounds. The listing page has an "Add to Claude" link.